Keisha recently joined a county's digital services team. A friend who codes elsewhere mentioned a quicker setting in Claude Code, and Keisha has spent twenty minutes searching her agency's Claude Desktop for the switch. She is about to open a help desk ticket.

The setting her friend described is Claude Code's fast mode, and it isn't available in Claude for Government. Because her agency uses Claude for Government, there is nothing for her to find or turn on, and its absence is not a fault in her installation.

What Keisha can change is the model. The model picker in Claude Desktop shows which Claude model is answering and lets her switch among the models her organization's seat tier allows.